**Someone switched on metrics logging in Claude Code. Does zero data retention mean those usage stats vanish too?**

Those statistics can be kept. With metrics logging enabled in Claude Code, productivity data such as usage statistics is exempt from legacy zero data retention (Legacy ZDR) and may be retained.

Claude Code itself is covered by Legacy ZDR when it is used with API keys from a Commercial organization, meaning an organization under Anthropic's Commercial Terms of Service as opposed to a consumer Claude account. In that setup, Anthropic doesn't store prompts or responses at rest after the API response is returned, except where needed to comply with law or combat misuse. Claude Code on Claude Enterprise is a different case: Legacy ZDR doesn't cover it, and it has a separate ZDR offering.